`/sox-testing` is the command behind the example SOX (Sarbanes-Oxley) testing workflow in the README of Anthropic's Finance & Accounting plugin. The example runs it twice for the period `2024-Q4`:

```
/sox-testing revenue-recognition 2024-Q4
/sox-testing procure-to-pay 2024-Q4
```

The first run generates revenue control testing workpapers and the second tests procurement controls. The user then reviews the sample selections and documents the test results.